A `model is not supported` failure shows up at the moment an agent is saved. On a self-hosted Claude Managed Agents server whose `inference.provider` is `anthropic` or `bedrock`, it signals that the server hasn't found the model named in the agent. These two providers normally find a model newer than the server's release in the provider's model list, so check whether that list is readable and, on Amazon Bedrock, whether the model is listed under another ID.